A QA analyst has to run Anthropic's computer use demo with different reasoning settings and with a beta option switched on, and she wants her scripted runs to flip those sidebar controls for her.

The `drive.py` Playwright script in the demo's `verify` skill, part of the claude-quickstarts repository, reads two environment variables. `THINKING=Off|Adaptive|Extended` clicks the matching thinking radio button. `TOKEN_EFFICIENT=1` ticks the checkbox labeled "Enable token-efficient tools beta".

The skill's example run sets only the first:

```sh
THINKING=Adaptive python drive.py 18501 claude-sonnet-5 computer_toolset_20260801 \
  "Take a screenshot, then zoom in on the taskbar and list the icons." out/ 240
```

That command uses port 18501, model `claude-sonnet-5`, tool version `computer_toolset_20260801`, output directory `out/` and a 240-second wait. Putting `TOKEN_EFFICIENT=1` in front of the command adds the beta checkbox. Both clicks happen before the prompt is sent.